`x-api-key` and `anthropic-version: 2026-10-21` are the headers that a Plugins API request carries when it is sent without the SDK or the `ant` CLI. The credential is the Claude Enterprise organization's Enterprise Admin API key. If the request has a JSON body, it carries `content-type: application/json` as well.

```
x-api-key: <Enterprise Admin API key>
anthropic-version: 2026-10-21
content-type: application/json
```